**Glossary: terms for working with Claude in PHP**

**Agent SDK.** Not available for PHP. A PHP developer works with Anthropic's official PHP SDK, the `anthropic-ai/sdk` package.

**Client.** The object through which the SDK sends requests. There are four classes, one per place Claude is reached: `Anthropic\Client` (Claude API), `Anthropic\Bedrock\MantleClient` (Amazon Bedrock), `Vertex\Client` (Google Vertex AI) and `Foundry\Client` (Microsoft Foundry).

**Content block.** One entry in the array `$message->content`. The array is polymorphic, meaning that its entries can be of different classes: `TextBlock`, `ToolUseBlock` or `ThinkingBlock`. Reading `->text` from `content[0]` throws whenever that entry is something other than a `TextBlock`, so code tests `$block->type === 'text'` before it reads.

**Manual tool loop.** Tool-handling code that the application writes itself in place of the tool runner. It is the approach for `MantleClient` and `Foundry\Client`, which have no `->beta` through at least SDK 1.22.0.

**Raw schema.** A schema for structured output supplied directly, without a helper class. Requests through `MantleClient` or `Foundry\Client` use one, since those clients do not accept `StructuredOutputModel` classes through at least 1.22.0.

**`StructuredOutputModel`.** The classes that the PHP SDK provides as helpers for structured output.

**`ThinkingBlock`.** A content block that can sit ahead of the text when extended thinking is enabled, which is one reason position 0 cannot be assumed to hold the answer.

**Tool runner.** A beta helper for tool use, called as `$client->beta->messages->toolRunner()`. It hangs off `->beta`, so it is out of reach on a client that lacks that property.